@quickdesign/cli v1.0 appears as the last entry on the README roadmap of the QuickDesign command-line interface. Three items are planned for it: plugins, telemetry that users opt in to, and a Homebrew tap. Unlike v0.1, v0.2 and v0.3, which the roadmap checks off, v1.0 is not marked complete.